Hana wrote a helper that grants people access to Claude projects at her translation bureau. Now staff rotate between client accounts, so she copies the helper to handle role changes and departures, keeping the project's identifier as the first argument.

That argument order fits only `members.add`, which takes the workspace ID positionally. In the Python SDK, the Admin API's `members.update` and `members.remove` take the user ID first and `workspace_id` as a keyword:

```python
import anthropic

client = anthropic.Anthropic()

member = client.organization.workspaces.members.update(
    "user_01WxYzAbCdEfGhJkMnPqRsTu",
    workspace_id="wrkspc_01JwQvzr7rXLA5AGx3HKfFUJ",
    workspace_role="workspace_admin",
)

removed_member = client.organization.workspaces.members.remove(
    "user_01WxYzAbCdEfGhJkMnPqRsTu",
    workspace_id="wrkspc_01JwQvzr7rXLA5AGx3HKfFUJ",
)
```

Both calls need Admin API credentials. With an `org:admin` token in `ANTHROPIC_AUTH_TOKEN`, she unsets `ANTHROPIC_API_KEY` first. Organization admins and billing members can't be removed from workspaces while they hold those organization roles.